A firmware team stores its flashing and test procedures next to the code, and its agent has been picking them up from the repository. The team now needs the agent's commands to run on a bench machine wired to real circuit boards, and it expects the pickup to continue.

It won't. In Claude Managed Agents (beta), that behavior is repository skill discovery, a feature of cloud environments, where Anthropic runs the sandbox. Running commands on the bench machine means a self-hosted sandbox, in which a worker program that the team runs carries out the agent's bash and file tool calls. Repository skill discovery is one of the features given up there. Skills as a whole are not lost, because your skills carry over in a switch to a `self_hosted` environment. The team should stop relying on discovery from the repository, which it also has to mount itself.